**Q: My friend asks Claude on her iPhone "what's nearby for dinner?" and gets suggestions around her. On my work account, which is a Team plan, it doesn't use my location. Did I break a setting?**

Your plan explains it. Members of Team or Enterprise plans can't access the location tool in the Claude iOS app at this time, so granting a permission won't change that for your work account.

On other Claude plans, the location tool lets Claude use the device's location for contextual suggestions about nearby places and services. A user types something like "Find good restaurants near me that are open now," and Claude requests location access if it hasn't already been granted. Claude then offers suggestions based on where the user is, and those places can be viewed on a map with navigation directions.